**Clearing out a retired project's entry**

A game studio finished a seasonal event months ago and archived its workspace. Mei, who keeps the studio's Anthropic organization tidy, notices that the old workspace ID still sits on the workspace list of a telemetry destination, the place that spans are sent to. She assumes the entry is stuck there because the workspace is no longer active.

It is not stuck. The Claude API lets an archived workspace be removed from a destination's list with the same endpoint used for any other workspace:

```
DELETE /v1/organizations/telemetry_destinations/{destination_id}/workspaces/{workspace_id}
```

Mei supplies the destination's `tdst_...` ID and the archived workspace's `wrkspc_...` ID. If the workspace turns out not to be on the list, the API answers 404, and if the destination's `workspaces.type` is `all`, it answers 400 because no list exists.